**Q: I'm an Owner, we have the unified HIPAA configuration applied, and developers want domains opened for their own Claude Code cloud environments. Where do I start, and is there anything to watch for?**

Go to **Organization settings > Capabilities**, turn on the **Allow network egress** toggle, and accept the notice if one appears. This covers Claude Code sessions in **Default** and in members' other personal environments. Shared environments don't get these domains.

Watch for two things. Code execution in chat and Cowork can also reach the domains you allow under this toggle. Values saved earlier also apply again as soon as the toggle is on, so check the **Domain allowlist** and **Additional allowed domains** rows right away and change any values you no longer want.